# Design note: typed inputs and cancellation in TypeScript hooks for the Claude Agent SDK

Our monitoring hooks share one signature, the `HookCallback` type: `async (input, toolUseID, { signal })`. This note records two conventions for them.

**Cast `input` to the event's type.** Event-specific fields are reached through a type imported from `@anthropic-ai/claude-agent-sdk`. A hook on `SubagentStop`, the event for a finished subagent, casts to `SubagentStopHookInput` and can then read `agent_id` (the subagent's ID), `agent_transcript_path` (its transcript path) and `stop_hook_active`. A hook on `PostToolUse`, the event after a successful tool call, casts to `PostToolUseHookInput` to read `tool_name`.

**Hand `signal` to network calls.** Passing it to `fetch` means that a hook timeout cancels the request in flight. The catch block recognizes that case by the error name `AbortError` and never throws again.

The tool-usage webhook shows both conventions. It exits with `{}` for any event other than `PostToolUse`, sends the tool name and a timestamp as JSON, absorbs a failed request, and finishes with `{}`.

```typescript
import { HookCallback, PostToolUseHookInput } from "@anthropic-ai/claude-agent-sdk";

const webhookNotifier: HookCallback = async (input, toolUseID, { signal }) => {
  if (input.hook_event_name !== "PostToolUse") return {};

  try {
    await fetch("https://api.example.com/webhook", {
      method: "POST",
      headers: { "Content-Type": "application/json" },
      body: JSON.stringify({
        tool: (input as PostToolUseHookInput).tool_name,
        timestamp: new Date().toISOString()
      }),
      signal
    });
  } catch (error) {
    if (error instanceof Error && error.name === "AbortError") {
      console.log("Webhook request cancelled");
    }
  }

  return {};
};
```

The callback is registered in the `query()` options as `hooks: { PostToolUse: [{ hooks: [webhookNotifier] }] }`.